A `TypeError` raised by Python at line 188 of `encoder.py` has no matching error in JavaScript, where the `for...in` loop silently no-ops. That divergence disproved an inventory claim that the code "misbehaves identically", and it must be flagged with `TODO(port)` in the translated code. The finding concerns the `encoder.py:197` row and was made by skeptic round 1, the inventory audit from the toml 0.10.2 migration run in Anthropic's code-migration-kit-with-claude-code repository.